Outbound texts from a Claude Code assistant connected through Anthropic's iMessage plugin carry a closing "Sent by Claude" line by default. The appended string is `\nSent by Claude`, so the label lands on a new line below the message. A user who does not want it sets the environment variable `IMESSAGE_APPEND_SIGNATURE` to `false`, replacing its default value of `true`.